Baseline performance is the score that your initial prompt gets when it first runs through a prompt evaluation framework. A low baseline is no reason for discouragement, since it leaves plenty of room to demonstrate improvement. In the athlete meal-planning example of Claude Academy's course Claude with Google Cloud's Vertex AI, the initial prompt averaged 2.3 out of 10 with a 0.0 percent pass rate over 50 test cases, and the course calls that score perfect for a starting point.